An independent security researcher has noticed a weak pattern in how Model Context Protocol (MCP) clients spawn local servers. She belongs to no member company and assumes that she needs an invitation to get it discussed at a meeting.

No invitation is needed. Ahead of each monthly call of the MCP Security Interest Group, the facilitators post a call for agenda in the `#security-ig` Discord channel, and anyone can add topics to it. Her steps are to join `#security-ig` on the MCP Contributors Discord, watch for the facilitators' post, and add her topic there. The channel's address is https://discord.com/channels/1358869848138059966/1379811011669921883. The monthly forum call then triages and routes the topics on the published agenda. Discussion also runs asynchronously in the channel between calls, so she can raise the subject there before the meeting.